**Q: My connector is declared in `.mcp.json`, so the claude-for-legal law-student setup should show it with a ✓, shouldn't it? I got a ⚪ instead.**

A: A declaration is not enough for a ✓. When probing connectors, the law-student plugin's cold-start-interview skill tells Claude to report ✓ only if an MCP tool call actually succeeded. A connector that is configured but untested is to be marked ⚪, together with a one-line how-to for confirming it, and that is what you saw. The skill forbids reporting ✓ on the basis of `.mcp.json` declarations alone. Its stated reason is that doing so "misleads users into thinking something is wired up when it isn't."